Deflection rate is the percentage of customer inquiries that a Claude support chatbot handles successfully without human intervention. It is used to evaluate the business impact of employing Claude for support, as opposed to Claude's performance on an individual task. The typical target is a range of 70–80 percent rather than one fixed number, and it depends on how complex the inquiries are.